Sensitivity label blocking is an Enterprise plan setting for Claude for Excel, PowerPoint, Word, and Outlook. An organization uses it to pick the Microsoft Purview sensitivity labels that these add-ins do not work with. For as long as a document or email carries one of the chosen labels, Claude does not read it, and the task pane displays a message in its place. The coverage is partial, because some files and surfaces fall outside it, so the setting should not replace the organization's own access controls.